# Thirty minutes on the clock: a timeline of a new connector sign-up

When a person signs up with Claude while adding a connector (a beta feature), Claude's authorization request to the connector's authorization server lasts 30 minutes. The intermediate times below are illustrative; only the limit is fixed.

**Minute 0.** Claude's request arrives. The server validates it and saves it in the browser session together with the current time, which it needs for the final check.

**Minute 2.** The person returns from Claude's approval page. The server checks the callback's `iss`, exchanges the code, and validates the ID token. It looks for an account by `sub` (the person's identifier for the OAuth app) and then by email address. A matching address can require a login first; here nothing matches.

**Minute 3.** With no account on file, the product presents its privacy policy and its own terms. It creates the account only afterward. If the server resets the session at login, Claude's saved request moves to the new session.

**Minutes 4 to 8.** The product's sign-up steps, if it has any, run in the same browser session and stay short. These pages might open in a phone's browser or a small window, so they need to be checked at that size.

**Minute 9.** The person allows access on the permission screen. The saved time is less than 30 minutes old, so the server redirects to the request's `redirect_uri` with its authorization code and Claude's `state`. It uses status 302 or 303, since a 307 sends the form's contents to the client.

**Past minute 30.** Claude refuses a late redirect, so the server doesn't send one and asks the person to connect again from Claude.